**Legacy ZDR versus Enterprise Frontier Safeguards: what differs if I care about bringing my own key?**

Only one of them accepts the key. Enterprise Frontier Safeguards (EFS) is a form of zero data retention (ZDR) on Claude Platform, currently in beta. In an EFS workspace, the Sealed Safety Data is written to storage that you own, and you can attach a customer-managed encryption key (CMEK) to that workspace.

A workspace on legacy zero data retention (Legacy ZDR) can't take a key. CMEK encrypts stored data, and Anthropic doesn't store your prompts or responses under Legacy ZDR. So "ZDR workspaces can't use CMEK" is too broad a statement for Claude Platform: it holds for Legacy ZDR and not for EFS.